**Conclusion of "MCP Server Types: Deep Dive"**

"MCP Server Types: Deep Dive", the server types reference in the plugin-dev toolkit's mcp-integration skill, ends by saying that a Claude Code plugin's Model Context Protocol (MCP) server type should be chosen by use case. It pairs each of four types with a situation. Stdio (standard input/output) is for local, custom or NPM-packaged servers. SSE (server-sent events) is for hosted services with OAuth. HTTP is for REST APIs with token auth, and WebSocket is for real-time bidirectional communication.